**Our Anthropic organization has Legacy ZDR and serves customers directly on Claude Platform. We want to reuse it for Amazon Bedrock ZDR. Any side effects I should plan for?**

There's one to handle before anybody accepts the terms. In an organization that has Legacy ZDR and also serves end customers on Claude Platform, accepting the terms for zero data retention (ZDR) turns ZDR on there too, even though you were only setting up Amazon Bedrock. It reaches every workspace that doesn't have 30-day retention.

Because ZDR on the models that your terms cover is only for eligible business customers, separate that Claude Platform traffic first, and have the admin accept afterward.